Consider two prompts for a Claude API application that both produce the right number, one written as `4` and the other as `4.0`. If an exact-match scorer accepts only the first form, that prompt ranks higher without being any more accurate. Whenever correct answers are frequently marked wrong like this, part of what the eval measures is how well each variant fits the scorer's flaws. Those flaws are known as the grader's blind spots.